`TryPickCitationsWebSearchResultLocation` has an `s` after `Citation`, and so does `TryPickCitationsSearchResultLocation`. Both are accessors on `TextCitation`, the union that represents a citation in the Claude API C# SDK. The three accessors for documents use the singular: `TryPickCitationCharLocation`, `TryPickCitationPageLocation` and `TryPickCitationContentBlockLocation`. Copying a document accessor's pattern to write a search one is an easy way to get the name wrong, because the prefix changes from `TryPickCitation` to `TryPickCitations`.